The fhir-developer-skill in Anthropic's anthropics/healthcare repository lists two value sets (allowed enum values) for the FHIR Condition resource. Condition.clinicalStatus takes `active | recurrence | relapse | inactive | remission | resolved`. Condition.verificationStatus takes `unconfirmed | provisional | differential | confirmed | refuted | entered-in-error`. Each set has six values, and the skill requires `422 Unprocessable Entity` for an invalid enum value.